**Confirm that a CA is unused before revoking it**

An install of a Claude Enterprise MCP tunnel stops serving requests the moment the certificate authority (CA) it relies on is revoked. Service returns only after the CA is replaced or an Owner adds it back. For that reason, an Owner should involve whoever operates the tunnel stack and revoke only a certificate that nothing uses. This is the procedure when claude.ai shows "Limit of 2 certificates reached".